**Which Anthropic headers does List Vaults accept?**

*I'm wrapping `GET /v1/vaults` in my own HTTP client. Which `anthropic-*` headers should the wrapper support?*

The beta List Vaults endpoint of the Claude API defines three headers, each marked optional:

- `anthropic-version`, a string.
- `anthropic-beta`, an array of AnthropicBeta values.
- `anthropic-workspace-id`, a string.

In the example requests, `anthropic-version` is `2026-10-21` and `anthropic-beta` is `managed-agents-2026-04-01`. The `anthropic-workspace-id` header appears in the Claude Platform on AWS example, where it is set to `$ANTHROPIC_AWS_WORKSPACE_ID`. Authentication is separate from these three: the request to `api.anthropic.com` sends `Authorization: Bearer $ANTHROPIC_API_KEY`.